**Zoom Video SDK platform options**

The Zoom Video SDK has five platform options in the custom video guide of the partner-built Zoom plugin for Claude. Web is for browser-based custom video. Linux is for headless bots and for raw media capture or injection. iOS covers custom video on iPhone and iPad, Android covers custom video on Android, and Desktop covers custom desktop video apps. Two of the five have a linked guide: Web points to `video-sdk/SKILL.md` and Linux points to `video-sdk/linux/linux.md`. The iOS, Android and Desktop entries have no link.